**Desktop requirement for dictation in Claude for M365**

Dictation in Claude for M365, which turns spoken prompts into text in the chat input, requires the desktop version of Excel, PowerPoint, Word, or Outlook. Office on the web does not offer it. The reason is technical: on the web the add-in is hosted in a browser, and browser-hosted add-ins cannot access the microphone. Running a desktop application is one of two requirements, the other being that the organization uses direct Claude authentication.